Outbound web identity federation in AWS IAM gives AWS a way to vouch to Anthropic that an account belongs to the company applying with it. Applicants to become an Enterprise Frontier Safeguards (EFS) platform on Amazon Bedrock, which offers EFS to its own end customers, enable it ahead of starting the application:

```bash
aws iam enable-outbound-web-identity-federation
```

The applicant also needs an AWS role that has the `sts:GetWebIdentityToken` and `sts:TagGetWebIdentityToken` permissions.